Viewing content and preserving content are separate actions, and they are logged under different rules. A view is recorded only when a person at Anthropic performs it. A preservation, which keeps specific content past the standard retention window, is recorded no matter how it began, including when an automated safety pipeline initiated it with no reviewer involved. In Access Transparency, views become `anthropic_access` events and preservations become `cmek_preserve` events, and the latter is the sole event type that automated processing can set off.